**Q: Online shop on WooCommerce. Does Claude's marketplace plugin Wordpress MCP handle that?**

It does, through a component named `wp-woocommerce`. In the Claude marketplace listing for the Wordpress MCP plugin, `wp-woocommerce` is described as "WooCommerce store management through the WordPress MCP Adapter." The listing says to use it when the user asks about "orders", "products", "customers", "sales", "inventory", "coupons", "WooCommerce", "store" or "ecommerce". A shop owner asking about stock inventory or about coupons would therefore be making the kind of request that `wp-woocommerce` is meant for. It sits alongside two other components in the same plugin: `wp-admin` for site administration and `wp-content` for posts, pages and media.